The JSON-RPC request `id` in the Model Context Protocol (MCP) lets a sender match a response to the request that produced it. SEP-2567 (created 2026-03-11) re-scopes its uniqueness rule, which had barred reuse "within the same session." A sender now MUST NOT issue a request whose `id` matches that of another request it has sent and not yet received a response for. The TypeScript and Python SDKs already comply through a monotonically increasing counter per client object. JSON-RPC 2.0 imposes no uniqueness requirement, so the constraint remains MCP-level.